# Design note: one tool-handling layer for Claude across clouds

**Context.** A service calls Claude through several platforms and models, and its tool layer must cope with parallel tool use, meaning several `tool_use` blocks in a single assistant turn.

**Platform coverage.** Parallel tool use is stable on Microsoft Foundry, Claude Platform on AWS, Amazon Bedrock (bedrock-runtime included), both the Google managed and Anthropic managed forms of Claude Models on Google Cloud, and the Claude API itself.

**Model coverage.** The supported model IDs fall into two groups:

- Version 5 and preview: `claude-opus-5`, `claude-opus-5-5`, `claude-opus-5-6`, `claude-sonnet-5`, `claude-sonnet-5-5`, `claude-sonnet-5-6`, `claude-haiku-5-5`, `claude-fable-5`, `claude-fable-5-1`, `claude-fable-5-2`, `claude-mythos-5`, `claude-mythos-5-1`, `claude-mythos-5-2`, `claude-mythos-preview`.
- Version 4: `claude-opus-4-5-20251101`, `claude-opus-4-6`, `claude-opus-4-7`, `claude-opus-4-8`, `claude-sonnet-4-6`, `claude-haiku-4-5-20251001`.

**Decision 1: always expect several calls.** Multiple calls per response are default behavior on these models, so the layer reads every `tool_use` block when `stop_reason` is `tool_use` and never assumes there is only one.

**Decision 2: schedule by tool type.** Execution order is left to the application, which may run calls concurrently, in listed order, or in a blend. The service runs its independent read-only tools together through `asyncio.gather` in Python to reduce latency. It runs tools that have side effects or shared state one after another.

**Decision 3: handle calls manually.** The SDK Tool Runner deals with multi-call responses and result formatting automatically, and it is the right starting point for most applications. This service writes its own handling because the per-tool scheduling in Decision 2 is custom ordering, which calls for direct control over how calls run.